A front-end designer named Kenji has heard from a customer that the company's booking form is hard to use with a screen reader. He wants to find accessibility problems and is checking whether the BrowserStack plugin for Claude has anything dedicated to them.

It does. The plugin's tool list includes four accessibility tools: `accessibilityExpert`, `fetchAccessibilityIssues`, `createAccessibilityAuthConfig`, and `getAccessibilityAuthConfig`. The last two form a create-and-get pair for an accessibility auth configuration, and `fetchAccessibilityIssues` names the retrieval of issues directly. BrowserStack's listing says accessibility checks can be run from plain English prompts, so after choosing Add to Claude on the marketplace page, Kenji can ask in ordinary words for an accessibility check of the booking form.